Mei teaches an evening programming class, and a student asks whether one extra sentence in the instructions to Claude could make a difference anyone can measure. She wants a worked case with numbers.

The prompt evaluation example in the Claude Academy course on Claude with Amazon Bedrock supplies one. Prompt v1 said "Please answer the user's question:" followed by the question. Prompt v2, shown in Python, added one instruction after the question:

```python
prompt = f"""
Please answer the user's question:

{question}

Answer the question with ample detail
"""
```

Both versions went through the same pipeline, with three test questions sent to Claude and a grader scoring the responses on a 1-10 scale. Prompt v1 averaged 7.66 and prompt v2 averaged 8.7. The higher score suggests that "Answer the question with ample detail" improved performance across those test cases. Mei's students can measure their own edits the same way.